Plain lines like `Invoice #12345`, `Customer: Acme Corp`, `2 widgets at $150.00 each` and `Total: $500.00` serve directly as extraction input below. An f-string joins them to a four-word instruction inside a single user message for `claude-opus-5-6`.

```python
import anthropic
from pydantic import BaseModel

class Invoice(BaseModel):
    customer_name: str
    total_amount: float

client = anthropic.Anthropic()
invoice_text = """
Invoice #12345
Customer: Acme Corp
2 widgets at $150.00 each
Total: $500.00
"""

response = client.messages.parse(
    model="claude-opus-5-6",
    max_tokens=4096,
    output_format=Invoice,
    messages=[
        {"role": "user", "content": f"Extract invoice data from: {invoice_text}"}
    ],
)
```

The wanted fields and their types are declared in the Pydantic class, which the Anthropic Python SDK accepts as `output_format`. Defining the response's shape by schema is what Claude Platform calls structured outputs.